`--log-format json` makes the `ant` CLI worker write its logs as JSON, the format to use for structured log ingestion. The worker is the prebuilt command-line program that serves a `self_hosted` environment in Claude Managed Agents (beta).

```bash
ant beta:worker poll --log-format json
```

Without the flag, the log format is `text`.